**We offer Enterprise Frontier Safeguards to our customers and have a second Anthropic organization for internal work. Is there any harm in just opening the Verification Portal from the internal one to look around?**

There can be. If you offer Enterprise Frontier Safeguards (EFS) to your customers, don't open the Verification Portal from your internal organization yet, and don't switch to that organization while you're in the portal. Either action can block the link. The risk lasts until your internal organization is linked to the organization that serves your customers. Getting EFS for an internal organization has a defined order of steps, so follow that order before visiting the portal as the internal organization.